Where inference runs for a Claude model in Microsoft Foundry is a choice made at the time the deployment is configured. To have the Anthropic-operated service run on Azure infrastructure, a developer selects the hosting option called "Hosted on Azure". To have it run on Anthropic infrastructure, the selection is "Hosted on Anthropic". The operator does not change with the choice, because Anthropic runs the service under either option.